A fallback credit token redeems only on a retry that matches the refused request. Under this Claude Messages API beta, the prompt, the tools and the thinking blocks have to be repeated exactly, while the retry goes to a permitted fallback model within 5 minutes. The fallback credit redemption reference has a list, Fields that must match, showing what is allowed to change. A token that fails produces a 400 error by default.